**The `relevance` block in a Claude Code marketplace entry**

A `relevance` block is an object that you add to a plugin's entry in `marketplace.json`, the file that lists the plugins in an organization's marketplace. It defines signals, which are patterns that Claude Code tests against a user's session. Signals can cover the working directory, the files Claude has read, and the commands Claude has run. When the session matches a plugin's signals, Claude Code can suggest that the user install that plugin. In the terminal, suggestions from a marketplace appear only after an administrator allowlists it in managed settings.